Right after a developer's team blocked the cloud metadata endpoint in its session containers, the wrapper script that mints per-session tokens started failing, because it had been fetching the host's credentials from there. The team runs Claude Code self-hosted environments, in public beta on Team and Enterprise plans.

The failure follows from the block: the wrapper script and lifecycle hooks share the session container, so they lose metadata access too. She has two ways to fix it. The script can authenticate its token exchange with the session JWT against the organization's own token service, over allowlisted egress. Alternatively, it can use a file-based web identity such as IAM Roles for Service Accounts (IRSA) on Amazon EKS.

One condition applies: behind a self-hosted Agent Proxy, a session JWT exchange needs a runner that registers directly.